Getting a file ID for a local PDF is the first step before a Claude API message can point to that document. In the Anthropic C# SDK, open the file as a stream, wrap it in a `BinaryContent`, and pass it to `client.Files.Upload`; the ID is then read as `meta.ID` from the returned `FileMetadata`. The Files API needs no beta header here, given SDK 12.41.0 or later.

```csharp
AnthropicClient client = new();

FileMetadata meta = await client.Files.Upload(new FileUploadParams
{
    File = new BinaryContent
    {
        Stream = File.OpenRead("doc.pdf"),
        FileName = "doc.pdf",
        ContentType = new("application/pdf"),
    },
});
```